Environment-issued and single-session credentials get an error when they are used to send messages in Claude Managed Agents (beta, header `managed-agents-2026-04-01`). If a request with a `user.message` event for a session with async tools uses a credential that Anthropic issued to the agent's environment, or one limited to one session, the status is 403 or 400. Send the message from your application instead.